**I'm writing my first MCP client and got the user's answer to an elicitation form. Can I name the entry in `inputResponses` anything I like, and what shape does the answer take?**

The name is fixed by the server. In the examples of Model Context Protocol SEP-2322 (Multi Round-Trip Requests, created 2026-02-03), every entry in the client's `inputResponses` reuses the key of the matching entry in the server's `inputRequests`. An elicitation is the server asking the user for information, and an accepted answer is an object with `"action": "accept"` and a `content` object that matches the server's `requestedSchema`. When the server asks under the key `resolution` for a string property also named `resolution`, the client sends:

```json
"inputResponses": {
  "resolution": {
    "action": "accept",
    "content": { "resolution": "Duplicate" }
  }
}
```

The SEP is a historical record, so check the current specification for later changes.